Three engineers at a game studio maintain a bug-triage agent. Its prompt lives in a one-off script, the IDs are pasted into a chat thread, and nobody can say what changed last week.

Claude Managed Agents treats agents (model, tools, system prompt) and environments (the sandbox) as version-controlled definitions. They are written as files and synced with `ant apply`, a command of the `ant` CLI, which should be version 2.18.0 or newer. The agent file is Markdown with YAML frontmatter and the system prompt as its body, and the environment file is YAML:

```sh
ant apply --dry-run -v agents/triage.md environments/triage.yaml
ant apply agents/triage.md environments/triage.yaml
```

The first command prints the plan and changes nothing. The second asks, then creates, and rerunning it after an edit updates. The resulting IDs land in `claude-lock.json`. Commit it beside the files, because without it the next `ant apply` creates duplicates.